An insurance brokerage sorts incoming emails into claim categories with the Claude API. Each call sends the same forty labeled examples and instructions, followed by one new email. The developer turned on prompt caching by marking the very last block of the prompt, yet no call ever reuses an earlier one.

Prompt caching is a prefix match: the cache key comes from the exact bytes of the prompt up to each `cache_control` breakpoint. With the breakpoint after the email, the key includes text that is new on every call. Each request therefore writes its own distinct cache entry, and nothing is ever read.

The breakpoint belongs at the end of the shared portion, right after the last example, with the email left unmarked behind it. The same placement applies whenever a large fixed preamble (few-shot examples, retrieved docs, instructions) is followed by a final question that differs.